**Picking out hand-made groups from synced ones**

When comparing Claude Enterprise groups with an identity provider's directory, it helps to separate the groups that the provider synced from the ones built by hand in claude.ai. The Claude Compliance API labels each group record with its origin. Manually created groups read `direct`, and groups provisioned over SCIM, the System for Cross-domain Identity Management, read `scim`. The field that holds this label in the `GET /v1/compliance/groups` response is `source_type`.